Two retries are too few for a program that has a four-minute test run going in the background. That is the normal situation with async tools on the Claude Messages API, where a slow tool keeps working between requests. If the API is overloaded briefly, the Python SDK's default of 2 retries runs out and the loop ends mid-run. Anthropic's example loop allows 10. The loop still ends if the last retry fails or the SDK doesn't retry the error, and its cleanup then stops the running work. The setting is `max_retries`:

```python
client = anthropic.Anthropic(max_retries=10)  # SDK default: 2
```